`serve: false` turns off the browser console on a self-hosted Claude Managed Agents server, which serves the console by default. Add it to the `console` section of the settings file, and create the section if the file has none:

```yaml
console:
  serve: false
```

Restart your servers afterward. The console is no longer served, while agents and sessions keep working through the API.